A student building a Claude Code mod called `hello-tabs`, a plugin that opens a pane with two tabs and a counter, has been listing the pane's session values and their types in a code comment. Nothing checks the comment, and he wants the list somewhere that tooling can use.

Values kept in `$.state`, the reactive state that lasts for a session, are declared in a TypeScript type declaration file. He saves this as `hello-tabs/types/index.d.ts`:

```typescript
declare module 'claude-code' {
  interface PluginState {
    'hello-tabs': {
      tab: 'one' | 'two'
      count: number
    }
  }
}
```

The outer key inside `PluginState` is the plugin's name. Each entry under it is one value and its type: `tab` is either `'one'` or `'two'`, and `count` is a number. For `claude plugin validate` to check the code against the file, the manifest also needs a `types` field holding its path.